GitHub Issues at https://github.com/anthropics/claude-code/issues is where you can search for an existing Claude Code bug or file a new one. For problems met in the Code tab of Claude Desktop, use it when the same problem also reproduces in the standalone `claude` CLI, the terminal version of Claude Code. Check any log excerpts before posting them to a public issue, since they can contain file paths and other details from your environment.